**How do I know whether our Claude Enterprise MCP tunnel needs migrating, and where do I start?**

An MCP tunnel in Claude Enterprise needs migrating in two cases: it doesn't run one of the supported releases, or it needs a later release than the one it has. Find your starting point before you change anything, because the steps for reaching the current release depend on what the tunnel runs today, and following the wrong ones can cut the tunnel off. In claude.ai, open **Organization settings > Tunnels** (https://claude.ai/admin-settings/tunnels) and go to the tunnel's own page. The sections, banners and tokens shown there tell you which migration path applies.